**How to start a Claude plugin from a working example**

A plugin is a folder of skills, commands, agents, and MCP connectors that people add to Claude as one unit. These steps produce a folder with a valid manifest, the file that identifies the plugin.

1. Read an existing plugin. Anthropic's `knowledge-work-plugins` repository (github.com/anthropics/knowledge-work-plugins) contains the role plugins listed in Anthropic's directory. Begin with `productivity`, which is compact: a short manifest, an `.mcp.json`, four skills, and no build step. Take its structure and leave its contents.

2. Create `.claude-plugin/plugin.json` with the fields that every Claude surface and the directory read:

```json
{
  "name": "expense-reports",
  "displayName": "Expense Reports",
  "version": "1.0.0",
  "description": "File, track, and approve expense reports from a conversation, using your finance system's connector and your company's approval rules.",
  "author": { "name": "Example Corp", "url": "https://example.com" },
  "license": "MIT"
}
```

3. Choose `name` with care, since people install and refer to the plugin by it. Use lowercase words joined by hyphens, make it specific to your product, and never change it after release. A new label belongs in `displayName`.

4. Write `description` for someone who hasn't installed the plugin yet, and plan to raise `version`, the release number people see, with every release.

5. If Claude Code is installed, check the folder from its parent directory:

```bash
claude plugin validate ./expense-reports
```

The command prints `✔ Validation passed` when the manifest and any component files parse. When they don't, it names the field to fix.